**Matching a tool result to its call in a Managed Agents session**

A custom tool result has to say which call it belongs to. In Claude Managed Agents, the agent's call arrives as an `agent.custom_tool_use` event, and that event's own ID, for example `sevt_abc123`, is the link. Keep the ID when the event arrives. With the Go SDK's beta types, put it in the `CustomToolUseID` field of `anthropic.BetaManagedAgentsUserCustomToolResultEventParams`. Below, `event` is the tool use event being answered.

```go
answer := anthropic.BetaManagedAgentsEventParamsUnion{
    OfUserCustomToolResult: &anthropic.BetaManagedAgentsUserCustomToolResultEventParams{
        CustomToolUseID: event.ID,
        Content: []anthropic.BetaManagedAgentsUserCustomToolResultEventParamsContentUnion{{
            OfText: &anthropic.BetaManagedAgentsTextBlockParam{Text: "Build succeeded."},
        }},
    },
}
```